# Design note: a local linter for plugins published through the Plugins API

**Problem.** Claude Enterprise teams publish plugins with `POST /v1/organizations/plugins` and new versions with `POST /v1/organizations/plugins/{plugin_id}/versions`. An upload that breaks a requirement returns `400` (unless that rule specifies otherwise) and stores no plugin or version. The response has no `error_code`, and its `message` might name only some of the problems, so authors can face several rounds of fixes. A linter that reports everything at once shortens that loop.

**Manifest checks.** Confirm that one manifest exists, at `.claude-plugin/plugin.json`, and that it declares `name`. The test for `name` must accept lowercase letters from any alphabet, so an ASCII-only pattern is too strict. Digits and hyphens are also valid, up to 64 characters; uppercase, spaces, underscores, and other punctuation are not. Limit `displayName` to 64 characters and `description` to 500.

**Component checks.** Parse every `SKILL.md` in `skills/` or in a path that the manifest lists under `skills`. Each needs valid YAML frontmatter with `name` and `description`, and neither value may hold XML tags like `<example>`. Detect duplicate names separately among skills, commands, and agents. For commands and agents in subfolders of `commands/` or `agents/`, include the subfolder in the name, except where the manifest names that file or subfolder directly.

**Path checks.** Flag files under a top-level `bin/`, absolute paths, `..`, and characters beyond letters, digits, spaces, and `_ . - / ( ) ,`. Flag pairs differing only by letter case, Unicode normalization, or trailing dots and spaces.

**Known gap.** The server applies further checks, so the pipeline must still handle a refusal after a clean lint.